**I'm reading through the lesson differentiation skill for Claude for Teachers, and I noticed the render step produces HTML as well as Word files. Is Claude supposed to tell the teacher about those HTML files?**

It isn't. On the Word path of the k12-lesson-differentiation skill (in the anthropics/k12-teacher-skills repository), the render command writes `.html` files in addition to the Word documents, but the skill instructs Claude never to link or name those `.html` files. The skill also restricts Claude's vocabulary for formats: the only format word it is to use in its prose is "Word document". From the teacher's side, the delivery is described purely as Word documents, while the `.html` files remain behind the scenes as working files.